**Onboarding an app onto OneSignal from Claude Code**

Getting an app onto OneSignal involves adding the SDK to the codebase, configuring push credentials, and checking that a notification actually arrives on a device. A developer working in Claude Code can hand these steps to Claude, which carries them out on the developer's own app. The tool built for this kind of coding-agent onboarding is the OneSignal plugin, found in the Claude plugin marketplace.